`input_schema`, the argument of the `tool()` decorator that defines an MCP tool's input parameters in Claude's Python Agent SDK, accepts three forms. The recommended one is a simple type mapping from field names to Python types:

```python
{"text": str, "count": int, "enabled": bool}
```

The second form is JSON Schema, intended for complex validation. The third is a TypedDict class, which acts as a typed schema.